**Q: My admin set the Teams posting tool to Always allow before November 9, 2026, yet Claude still asks me every time. Will that ever change?**

Yes, from December 9, 2026. On Claude's Team and Enterprise plans, on or after that date, you can choose Always allow for any Teams write tool of the Microsoft 365 connector that your admin sets to Always allow. These are the tools that send a chat message or post or reply in a channel. The admin's setting is the condition: this choice covers the tools your admin has set that way. The exception doesn't apply in organizations that have enabled HIPAA.